**Claude Desktop and Agent SDK sessions closed with a question open**

Claude Desktop and Agent SDK sessions were changed in Claude Code 2.1.328 (November 19, 2026) to end the turn when closed with a question open. Previously they continued without an answer. The change applied to sessions on third-party providers and to sessions with telemetry or feature flags turned off.